**We use skills with Claude Managed Agents already. I assumed I'd upload them through the Skills API on Amazon Bedrock too and get the prebuilt ones. Correct?**

Neither part carries over. The Amazon Bedrock beta of Claude Managed Agents comes without a Skills API, and it includes no prebuilt skills.

Skills still work there, but each one is a folder that you provide. You can keep skill folders in the sandbox, which is where the agent's built-in tools run. If that sandbox is Amazon Bedrock AgentCore Runtime in your AWS account, Amazon S3 is a second place to keep them. AWS's "Add tools and skills" page has sample requests that use skills.